Sales staff complain that the legal team's standard emails are hard to follow, so a commercial lawyer sets out to write a new reusable one. She worries that simpler wording might drop something the law requires.

The drafting step of the Template Creation Guide asks for both plain wording and legal completeness. The guide belongs to the legal-response skill in the Legal Productivity Plugin of Anthropic's knowledge-work-plugins repository. Step four says to write in clear, professional language and to avoid unnecessary legal jargon for business audiences, while including all legally required elements. It also calls for placeholders for all variable content and, if the template is for email use, a subject line template.

Since hers is an email to sales staff, she trims the jargon, keeps every legally required element, marks changing details with placeholders such as `{{response_deadline}}`, and writes a subject line template too.